`jsonwebtoken` is the Node.js package used in the server-side example of the Video SDK authorization reference in the partner-built Zoom plugin for Claude. The example's `generateSignature` function builds the JWT payload, defaults `user_identity` to an empty string when no identity is given, and signs with the SDK Secret using the `HS256` algorithm.

```javascript
const jwt = require('jsonwebtoken');

function generateSignature(sdkKey, sdkSecret, topic, role, userIdentity) {
  const iat = Math.floor(Date.now() / 1000) - 7200; // 2 hours ago
  const exp = Math.floor(Date.now() / 1000) + 10;   // 10 seconds from now

  const payload = {
    app_key: sdkKey,
    tpc: topic,
    role_type: role,
    user_identity: userIdentity || '',
    iat: iat,
    exp: exp
  };

  return jwt.sign(payload, sdkSecret, { algorithm: 'HS256' });
}
```